# Troubleshooting: Claude Code never recommends an LSP plugin

**Symptom.** Claude edits files in a terminal session, but the **LSP plugin recommendation** dialog, which offers to install a code intelligence plugin for the file's language server, doesn't show up.

**1. Is the binary on your `PATH`, with the plugin still uninstalled?** Claude Code makes the offer only in that state, and only after Claude edits a file. Check from the shell you start `claude` in, for example with `which typescript-language-server`.

**2. Does a marketplace cover the file extension?** A code intelligence plugin for that extension must be listed in a marketplace you added or in the official marketplace that Claude Code registered for you. Where several list one, the official marketplace's plugin is the one offered.

**3. Has it already appeared in this session?** The limit is one dialog per session, triggered by the first matching file Claude edits. A second language edited afterward gets no dialog in that session.

**4. Were recommendations switched off?** That happens when you choose **Disable all LSP recommendations**, and also after five ignored dialogs. A dialog counts as ignored when nobody answers and Claude Code closes it after 30 seconds, and the count persists across sessions. In either case, open `~/.claude.json` and remove both the `lspRecommendationDisabled` and `lspRecommendationIgnoredCount` keys.

**5. Does the language lack an official plugin?** You can still connect its server. Write a plugin whose `.lsp.json` file names the server command and the extensions it handles, then load it with `--plugin-dir` or publish it to a marketplace.